**How to check a team deployment before moving to Claude Code 2.1.281**

Four changes in Claude Code 2.1.281 affect people who run Anthropic's coding tool on behalf of a team. Each step below covers one.

1. **Search runner wrappers for prompt flags.** Self-hosted runners began passing system prompts to Claude Code as private files in this release, where they had used command-line text, so a large prompt no longer fails the launch. Any wrapper or `command` hook that appends a system prompt flag must switch to the file form:

```text
--system-prompt          becomes  --system-prompt-file
--append-system-prompt   becomes  --append-system-prompt-file
```

2. **Read the `envHelper` paths in the Claude apps gateway.** Go through every `managedMcpServers` entry. The gateway refuses to start when an entry's `envHelper` path starts with `\??\` or `/??/`. Current Claude Desktop refuses to run a path in that form.

3. **Choose an auto mode classifier for direct API connections.** Auto mode relies on a permission classifier, and `CLAUDE_CODE_AUTO_MODE_SERVER` also applies on a direct Anthropic API connection from 2.1.281. A value of `1` opts in to the server-side classifier. A value of `0` opts out, and the local classifier then counts toward usage.

4. **Expect AGENTS.md support in more places.** The release changed support for AGENTS.md files so that it also works on Amazon Bedrock, Google Vertex AI, Microsoft Foundry and LLM gateways, and in sessions with telemetry disabled.